Five slash commands (`/audit`, `/doc`, `/fix`, `/report` and `/sr`) ship together with two named components, `accessfy-audit` and `accessfy-auditor`, in one Claude marketplace plugin. That package also holds `PostToolUse`, which runs after a tool call, and an Accessfy component that runs on your own computer. All of these items make up the contents of Accessfy Accessibility Checker – WCAG 2.2.